Writing a lunchtime tutorial for coworkers at a furniture importer, a developer needs an order for his slides. Some attendees will click through the Console, and others will type a command, so he fears that he needs two decks for building a shipment-tracking agent.

One deck is enough, because Claude Managed Agents onboarding follows the same four beats in the Console quickstart and in `/claude-api managed-agents-onboard`:

1. **Describe**: say what the agent should do and what kicks it off.
2. **Agent**: settle the agent config, which holds tools, skills, model and system prompt.
3. **Environment**: settle the environment config, the sandbox where tools execute.
4. **Session**: set up a run and test it live.

Credentials are flagged during the second beat and collected in the fourth, so his slide on access tokens goes near the end.